Error patterns in logs and slow requests each have a tool named for them: `find_error_pattern_logs` and `find_slow_requests`. Infrastructure and ClickHouse tables go with `describe_infrastructure` and `describe_clickhouse_table`. Alongside these sit `get_datasource`, `get_assertions`, `generate_deeplink`, and `ask_assistant`. All eight names appear in the Claude marketplace as tools of the Grafana Cloud plugin, which connects Claude to a Grafana Cloud stack.